CMEK (customer-managed encryption keys) on Claude Enterprise isn't retroactive. Data written before the organization's key takes effect remains encrypted with Anthropic's key. Search indexes follow a related rule: content indexed before that point stays under Anthropic's key until it's updated or deleted, and revoking the organization's key doesn't lock it. The key takes effect up to a day after it's added.